The circuit breaker in Claude Enterprise Inference hooks stops enforcement after sustained failures attributable to your AI security server. Four `webhook_error` types count toward it:

- `DlpWebhookTimeoutError`: no verdict arrived within the timeout you set.
- `DlpWebhookStatusError`: the HTTP status wasn't 200, as with a redirect.
- `DlpWebhookResponseError`: the status was 200, but the body is over 64 KiB or isn't a valid verdict.
- `DlpWebhookDisallowedAddressError`: the endpoint URL's host is `localhost`, an IPv6 address, or a private or internal IP address.

Shadow mode, where a deny blocks nothing, is the exception: no error counts there.